A test suite for a real-estate chat agent passes whenever a certain response header is missing, on the assumption that silence means the reasoning survived. The agent streams its replies through a partner cloud.

That assumption fails. The `anthropic-thinking-prefix-mismatch` header is an unpublished Claude API diagnosis of why a `thinking` block failed the preserved-thinking history check on models such as Claude Opus 5.5. When it is missing, the correct reading is "no diagnosis", which is different from "no break". It can be missed on streamed responses, and a partner cloud's proxy is not guaranteed to forward it.

Even when present, it may say little. The detail (kind, pattern, changed path) is supplied only for blocks that your own organization created, and other blocks get only the bare fact. The suite should detect breaks by diffing consecutive requests.